Before committing a sprint to a browser video feature, an engineering lead at a fitness coaching startup wants a checklist of what the team must have in hand.

The Zoom plugin's video-sdk/web skill names three prerequisites for the Zoom Video SDK for Web. The first is a modern browser: Chrome 80+, Firefox 75+, Safari 14+ or Edge 80+. The second is a set of Video SDK credentials, meaning an SDK Key and Secret obtained from the Zoom Marketplace at https://marketplace.zoom.us/. The third is a JWT token, a signature that is generated on the server side.

The last item means the project needs backend work as well as front-end code. The signature produced by the server is passed in when the client joins a session:

```javascript
await client.join(topic, signature, userName, password);
```